The Enterprise Search plugin in the Claude marketplace gives more complete results as more MCP sources are connected, according to its listing. These sources are the company tools that the plugin searches. The listing suggests an order for connecting them: start with chat, email and cloud storage, and then add the wiki, project tracker and CRM as needed.